# Ownership and access levels in Claude Docs

Claude Docs, the feature for writing documents with Claude and other people, separates a doc's owner from the people it's shared with. The owner is whoever created the doc. Everyone else gets one of three access levels, each of which includes the one before it. A Viewer can read the doc. A Commenter can read it and comment on it. An Editor can read, edit, and comment.

Two actions stay outside all three levels: renaming the doc and deleting it are reserved for the owner. An Editor who can rewrite every paragraph still can't do either one. Deletion can't be reversed. Claude Docs has no trash, and once the owner deletes a doc, it becomes unavailable to everyone it was shared with.

Exporting works the other way, since it isn't tied to a higher level. People can export most docs shared with them whether they are Viewers, Commenters, or Editors, and this includes people invited from outside the organization. The difference is a confirmation step: Viewers, Commenters, and people from outside the organization are asked to confirm each export.

Opening a doc as an invitee means signing in to Claude. Invited people and people in the owner's organization need a Claude account. An invitee from outside the organization can ask their own Claude to work on the doc, and the access level sets the boundary. Because Claude acts with the permissions of the person who asks, an outside contractor invited as a Viewer can't have Claude edit the doc.